**Denying reads of `.env` and `secrets/` across a Claude Code fleet**

An administrator may want three things at once in Claude Code: reads of `./.env` and `./secrets/**` denied, `bypassPermissions` mode unavailable, and a limit on which rules from `--allowedTools` or from developers' user, project, and local files take effect. The first two go inside `permissions`, while the third is a top-level key:

```json
{
  "permissions": {
    "deny": ["Read(./.env)", "Read(./secrets/**)"],
    "disableBypassPermissionsMode": "disable"
  },
  "allowManagedPermissionRulesOnly": true
}
```

Saved as `managed-settings.json`, this becomes managed policy. Scripts, MCP servers, and similar programs can nonetheless open those paths, because `Read` rules by themselves don't block them.